**Short version, please: what makes a checkpoint trustworthy?**

Two separate checks, for the Access Transparency transparency log (beta, Compliance API). First, the checkpoint needs a valid signature from a key in the fingerprint list that Anthropic publishes outside the API. That establishes that Anthropic's transparency log service issued it. Second, the origin line inside the signed text must equal a string you build yourself, `axt.anthropic.com/<organization UUID>`, with the UUID copied from the Organization page of the Claude Console. That establishes that the log is your organization's. Do not take the expected value from the `origin` field of `GET /v1/compliance/transparency_log/keys`. That field is informational, and it comes from the API you are verifying.